To collect the roles of typed messages in Claude API Ruby SDK v2 (API version `2026-10-21`), filter with `grep` and call the `role` method:

```ruby
roles = messages.grep(Anthropic::MessageParam).map(&:role)
```

Reading `message[:role]` yields `nil` on an instance made by `.new`, and the `:role` key is absent from its `to_h`, which is why the method is used. Filtering with `is_a?` would find nothing, since that test is `false` for `Anthropic::MessageParam`. A `case` statement is unaffected: its `when Anthropic::MessageParam` branch matches.